# Claude Code: where your code goes

Claude Code, Anthropic's coding agent, runs on your machine and reads source files locally. Only the portions needed for the current task are sent to the API to generate a response, and nothing is indexed or uploaded as a whole repo. Two actions send more. If you file a report with `/feedback`, or choose to share your session transcript after a survey, that conversation goes to Anthropic, including any code in it.